An incoming on-call engineer picks up a long-running migration job at shift change. He wants one picture of the whole run so far, showing every layer and how current the data is.

Chart 1 of the time chart in Anthropic's claude-tag-oncall plugin is that overview. The time chart splits a subject into lanes, meaning its layer roles, in outermost-first order: caller, scheduler or control plane, worker, child tasks, deliberate waits and retries, external dependencies. The overview draws one swimlane per lane in that order.

All swimlanes share an absolute-time x-axis, so the layers line up moment by moment. An "as of" marker sits at the right edge. The overview also carries an on-chart legend, which the plugin's charts reference allows only where a spec asks for one. The caption names the lanes and says what each colour means.